YAML frontmatter is the block of settings between two `---` lines at the top of each example Claude Code slash command in the plugin-dev plugin's command-development skill (anthropics/claude-plugins-official). The examples draw on four fields: `description`, `allowed-tools`, `model` and `argument-hint`, and a given command uses only some of them. The Markdown prompt body comes after the closing `---`. The `/security-review` example begins this way:

```markdown
---
description: Review code for security vulnerabilities
allowed-tools: Read, Grep
model: sonnet
---

Perform comprehensive security review checking for:
```